**Claude Desktop opens fine and picks up our managed config, but no chat, task, or Code session will start. Could our EDR be involved?**

It could, because that pattern is the known symptom. Claude Desktop launches a signed binary called the agent helper to run chats, tasks, and Code sessions. Binary-authorization or EDR software with path-based deny rules, for example Santa, CrowdStrike Falcon, or Microsoft Defender ASR, may stop that helper from launching. When it does, the app itself starts normally and reads the managed configuration, while chats, tasks, and Code sessions fail to start. Check whether your security tool is denying the helper. A failed download is the other cause worth checking for this behavior.